Claude's text editor tool, in its `text_editor_20250728` version, raises the input token count of any Claude API request that includes it. The size of the increase depends on the model. Claude 4.7 and later models, along with Claude Mythos Preview, need 974 additional input tokens. Claude 4.6 and earlier models need 745. Neither figure replaces the base tokens of the request: the prompt and the output are still counted, and the tool's tokens are added to them.